# Troubleshooting: Claude Code reports an MCP server as pending, rejected, disabled, or blocked

**Symptom:** `claude mcp get <name>` shows one of four statuses for a Model Context Protocol (MCP) server, and none of them describes a connection attempt.

**Cause:** These four statuses report a configuration decision. `claude mcp get <name>` prints them without connecting to the server. `claude mcp list` prints three of them and leaves out `Rejected`, so use `get` to see that one.

**``⏸ Pending approval (run `claude` here and approve when asked)``**
The server is project-scoped, comes from the project's `.mcp.json`, and hasn't been approved by you. Open a terminal in the project folder, run `claude`, and approve the server at the prompt.

**`Rejected (see disabledMcpjsonServers in settings)`**
A `disabledMcpjsonServers` entry in settings rejects this `.mcp.json` server. If you declined the server when asked, run this from the project folder:

```bash
claude mcp reset-project-choices
```

The command resets both your approvals and your rejections of the project's servers. Run `claude` there afterward and approve the server.

**`⊘ Disabled for this project (re-enable via /mcp)`**
The project's `disabledMcpServers` list names the server. Open the `/mcp` panel inside Claude Code and turn it back on.

**`✘ Blocked by enterprise managed policy`**
One of your organization's policies refuses the server. Ask your administrator which policy is responsible.

**Related symptom: the server appears in neither command.** A server blocked by an allowlist, a denylist, or another restriction in managed MCP configuration doesn't get the blocked status. It is hidden from both `claude mcp list` and `claude mcp get`.